IP allowlisting, tenant restrictions, group spend limits, and organization instructions are governance controls that Claude Academy references for a Claude Cowork rollout. Each has its own Help Center article: "Restrict access with IP allowlisting," "Enforce tenant restrictions," "Manage group spend limits," and "Set organization instructions." All four appear in the reference list of the "Set up and govern Cowork" page.